**Where an attached memory store appears in a self-hosted sandbox**

A memory store called "User Preferences" shows up for a Claude Managed Agents session at `/mnt/memory/user-preferences/`, whether the environment is cloud or self-hosted. No field controls that location, because it is derived from the store's name. The agent learns about it from the session's system prompt. In a self-hosted environment, where tools run on your own infrastructure, the files get there by download, using the per-session `secret` on the claimed work item as the credential. The component that performs the download is the SDK worker, `EnvironmentWorker`, in Python, TypeScript or Go.